**Q: Saw `schema_enforcement_failed` as a stop reason from the Claude API. What is it, and should my Python streaming tool loop run anything from that response?**

It means the output never matched the schema. A manual streaming tool loop, where your own code calls `client.messages.stream()` and executes the tools, should raise an error and run no tools for that response.

```python
response = stream.get_final_message()
if response.stop_reason == "schema_enforcement_failed":
    raise RuntimeError("output never matched the schema")
```

Do this test before you collect the `tool_use` blocks. Order matters if your loop also exits whenever a response has no tool calls: a response with `schema_enforcement_failed` and no `tool_use` blocks would otherwise leave through that ordinary exit without the error being raised.